After each run, the developer of a garden-planning app saves a text file of what the agent learned about a plot, such as soil type and which beds get shade, then pastes it into the next run's first message. Some runs overwrite newer notes with older ones.

Memory stores in Claude Managed Agents (beta) provide persistent memory across sessions. A store is attached to a session as a `memory_store` session resource, and it supports preconditions, versions and redaction. On self-hosted sandboxes, the SDK worker syncs a local copy of the store.

Headers need care. Memory store endpoints use `agent-memory-2026-07-22`, which the SDK sets on `client.beta.memory_stores.*` calls. Sending `managed-agents-2026-04-01` as well on such a request returns a 400. Attaching a store to a session counts as a session call, so it still uses `managed-agents-2026-04-01`.